**Q: I restructured my agent's system prompt so that the unchanging instructions can be cached. Where in the Claude Agent SDK output can I see cache token counts?**

Look at the result messages. Each result message in the Claude Agent SDK carries two fields for tracking prompt cache tokens: `cache_creation_input_tokens` and `cache_read_input_tokens`.

They are the numbers to watch after a caching change such as splitting a custom prompt in the TypeScript SDK, where the `SYSTEM_PROMPT_DYNAMIC_BOUNDARY` marker separates static instructions from per-request context and each block gets its own cache breakpoint. Logging both fields for every query, before and after the change, gives you the cache token counts to compare.